**What Dispatch did**

Dispatch let a user message Claude from their phone and have Claude work on their computer. Two devices were involved, each with its own role: the phone was where the user wrote to Claude, and the computer was where Claude did the work. The feature belonged to Claude Cowork and was available as a limited beta. It has been retired, so this description applies to how Dispatch worked in the past.